The Binder Gauntlet back-tests page warns that its reference structures are not like for like with a design's. Reference structure columns come from experimental structures, which lack disordered loops and termini (a median 6% of each sequence is unresolved) and so read slightly more hydrophobic than complete models. A design's columns come from a predicted complex. Eighteen of the 24 references have a structure and 15 have a partner chain, and antibody Fab chains were cut to the Fv (variable regions). Any table holding both kinds should say which is which.